Late in a project, freelance web developer Chloé asks Claude Code to read a client's new site. The request fails, even though she added this allow rule an hour earlier and `/permissions` lists it:

```json
{
  "permissions": {
    "allow": ["WebFetch(domain:example.com)"]
  }
}
```

Her rule isn't the only gate. WebFetch, the Claude Code tool that looks something up on a web page, also requires the URL to pass the WebFetch domain safety check. An allow rule approves the domain in her permissions, but the safety check still applies, so a fetch can fail for a domain she allowed.

Rewriting the rule won't help here. The check applies unless it's turned off with the `skipWebFetchPreflight` setting, which is the option Chloé has if she decides that Claude Code should fetch without that check.